An intake nurse receives a request for a device she has never reviewed. She has no idea whether Medicare addresses it in a nationwide policy, a regional one or a billing document. For this case the CMS Coverage MCP connector offers `cms_search_all`, which the Healthcare MCP Tool Reference in Anthropic's Prior Authorization Review Skill (`anthropics/healthcare`) calls a "Good starting point when document type is unknown."

The tool runs a unified search across three kinds of documents. NCDs, or National Coverage Determinations, are national-level Medicare policies. LCDs, or Local Coverage Determinations, are regional policies from Medicare Administrative Contractors. Articles are billing and coding guidance documents related to LCDs. One search covers all three, so the nurse does not have to guess first. Each type also has its own search tool: `cms_search_ncds`, `cms_search_lcds` and `cms_search_articles`.